**To save tokens, my agent loop shortens tool results from early in the conversation before each new request. With Claude Sonnet 5.6 I now hit 400s partway through a run. Related?**

Possibly, if your loop also returns Claude's thinking blocks. Thinking blocks are the parts of a response that carry the model's thinking, and adaptive thinking is always on for Claude Sonnet 5.6 (`claude-sonnet-5-6`). When an application sends those blocks back to the model, editing earlier turns of the conversation can produce a 400 error. Shortening an old tool result changes an earlier turn, so it is worth testing as the cause.

The "Preserved thinking" page explains why such edits can trigger the error: https://platform.claude.com/docs/en/build-with-claude/preserved-thinking. Read it before redesigning how your loop trims history.